**`sshHostCommands` (Code in Claude Desktop)**

`sshHostCommands` is a Claude Code settings key for SSH connections that get their host from the user's own command. Claude Desktop v3.6556.1 (2026-10-22) added these connections to Code in the macOS and Linux apps. To use one, add an entry with an `id`, `name` and `command` under `sshHostCommands`, then choose "Create" with that name in the environment menu. The feature is not available in third-party deployments.